**Where to get the output of a finished Claude batch**

Output from the Message Batches API can be big, which is the reason to stream it rather than pull everything down in a single download. There are two places to obtain it. One is the Console, an option that depends on your organization's permissions. The other is the address stored on the Message Batch object, in the property named `results_url`.